Clutch.co is listed in the Claude marketplace as a way to bring B2B service-provider discovery into Claude. B2B stands for business-to-business, so the providers in question are companies, such as agencies and consultants, that other businesses hire. The Clutch.co listing sums up its purpose in one line: "Find agencies, get quotes, and hire a trusted company for your next project".